A hook entry in managed settings that Claude Code can't load never runs, and the loss can be wider than one hook: when a source's whole `hooks` field is listed as ignored, every hook from that source is off. In a `claude -p` run, Claude Code reports this on stderr, with one line per problem under this header:

```text
Managed settings contain invalid entries, including PreToolUse/PermissionRequest hooks that are NOT loaded; fix or remove each entry:
```